# Decision Guide: Who Should Be Able to Reach Your MCP Inspector?

The MCP Inspector's web backend is a Node server that can launch processes, so where it listens is a security decision. This guide applies to Inspector v2. If you still run 1.x, note that it receives only security fixes and reaches end of life on January 1, 2027.

One fact drives every choice below: loading the Inspector's page reveals its API token. The backend places the token in the HTML returned by `GET /`, which keeps reloads and bookmarks working. The bind address therefore counts for more than the token's value, and setting your own `MCP_INSPECTOR_API_TOKEN` changes nothing about the disclosure.

| Your situation | What to do |
| - | - |
| Only you use it, on your own machine | Keep the default bind, `127.0.0.1`. |
| It must listen on one particular address | Bind that address. No opt-in is needed, because it is one deliberate exposure. |
| It must listen on every interface (`0.0.0.0`, `::` or an equivalent spelling) | The bind is refused unless `DANGEROUSLY_BIND_ALL_INTERFACES=true` is set. |
| Other people need to reach it | Put a real access-control boundary in front: an authenticating reverse proxy, an SSH tunnel or a private network. |

**Should you turn authentication off to make sharing easier?** No. `DANGEROUSLY_OMIT_AUTH=true` eliminates the token guard, after which anything that can reach the port can spawn processes as you and use any OAuth token that the Inspector holds. Never combine `DANGEROUSLY_OMIT_AUTH` with a non-loopback bind. The variable disables auth only when its value is `true` or `1`; every other value, `false` included, leaves auth on.